A soft delete and a permanent delete come from different roles in the retained-data part of an Enterprise Frontier Safeguards (EFS) S3 bucket on Claude Platform. Soft deletes under `slab/`, `media/` and `slab-manifest/` leave object versions in place, and Anthropic makes them through the maintenance role, which never removes a version. Removing versions for good happens only under `media/`, through the media-erasure role. Expect the same permissions whether these folders sit at the bucket's top level or under `safeguards-data/`, since retained-data grants and rules hold in both places.